**Is a few turns of ordinary chat enough to test whether my app edits history under Claude's thinking blocks?**

No. Plain turns never reach the code that makes such edits. On Claude API models with preserved thinking (for example `claude-opus-5-5`), the prefix check fails a thinking block when earlier content changed, so your test sessions should compact, add tools late, change instructions, switch models, or resume.

Run those real sessions with the beta header `anthropic-beta: thinking-binding-controls-2026-08-01` and the following setting on every request:

```json
{
  "thinking": {
    "type": "adaptive",
    "block_binding": {
      "prefix_mismatch_behavior": "error"
    }
  }
}
```

Any change your code makes in those sessions then produces the 400 "bound to a different conversation" error, which fails the build.